**Comparison: employee tools and contractor tools in the Gusto plugin for Claude**

The Gusto plugin, found in the Claude marketplace on claude.com, links Claude to a Gusto account so that the account's user can query and analyze payroll and people data. Among its tools, the named operations it gives Claude, some are named for employees and others for contractors. The two sets share a naming pattern in which a `list_` tool has a plural subject and a matching `get_` tool has a singular one.

| Subject | Employee side | Contractor side |
|---|---|---|
| The person | `list_employees`, `get_employee` | `list_contractors`, `get_contractor` |
| Pay | `get_employee_earnings_summary`, `get_compensation` | `list_contractor_payments`, `get_contractor_payment` |
| Payment groups | none listed | `list_contractor_payment_groups`, `get_contractor_payment_group` |
| Home addresses | `list_employee_home_addresses`, `get_employee_home_address` | none listed |
| Rehire | `get_employee_rehire` | none listed |

All six contractor tools fall into `list_` and `get_` pairs, covering contractors, contractor payments and contractor payment groups. The employee and compensation side has seven tools, of which only two pairs follow that pattern. The remaining three, `get_employee_earnings_summary`, `get_employee_rehire` and `get_compensation`, appear without a `list_` partner.

Four further tools deal with payroll and time tracking, and their names mention neither employees nor contractors. For payroll there are `list_payrolls` and `run_payroll`. For time there are `record_time` and `list_time_records`.